**Q: Confused newcomer here. The same old tool result gets removed either way, yet one method breaks thinking blocks on the Claude API and the other doesn't. How?**

The difference is where the removal happens. On Claude models that run the preserved-thinking check, the check compares the conversation as sent. When your code trims an earlier turn, what you send has changed, so the trim counts as an edit and later thinking blocks become invalid.

Context editing (clearing old tool uses or thinking) and compaction (summarizing and continuing) run on the server. The conversation you send stays as it was, so neither counts as an edit. That makes the server-side features the safe way to clear history on those models. Anthropic's Preserved thinking page says which models run the check.